**An error partway through removing a sign-off**

While tidying up old records, an engineer at a bike-rental app company clears a security sign-off in claude.ai, and an error appears. She had planned to tick "note removed" on her own checklist and is now unsure.

She was clearing an attestation on the Security posture page in claude.ai. An attestation records how the organization stands on a security control, and Anthropic stores it as fields plus a comment, the written answer saved with it. Ordinarily both are stored until someone clears the attestation or Anthropic deletes them along with the organization.

An error changes that expectation. If an error occurs while someone clears or replaces an attestation, its comment might stay stored. She should not treat the comment as deleted after this attempt. The same caution holds when the error happens during a replacement.